**Q: My group already has a shared folder on claude.ai. Could I drop a Claude Code artifact in there instead of adding people one at a time?**

You can on Team and Enterprise plans, provided you own the folder or are one of its editors. Move the artifact, meaning the live page Claude Code published, from the Artifacts page at claude.ai/artifacts. That page is available if you can use claude.ai chat.

Check who is on the folder before moving anything, because the move grants more than viewing. Everyone with access to the folder can then open the artifact, and the folder's owner and its editors can also change it.